A Claude Code user who wants to be walked through one of the core tasks step by step should turn to Anthropic's Common workflows resource. When the question is instead how to phrase a prompt or how to set up a project, the resource to read is Best practices. That is also where to find more on prompting patterns such as describing the outcome rather than the steps, or giving Claude a way to check its own work.